Timeseries, top-lists, tables and geomaps are the four forms in which a useful view of telemetry can be kept for a team once an investigation is over. Such views are stored as saved searches, which can carry tags and custom visualizations and can later be found and run again. Claude handles the creating, finding and re-running through the Bronto connector, listed in the Claude marketplace for Bronto's observability data platform.